`runner_pool_restricted` is a refusal that the Claude Tag API (beta, Claude Enterprise only) can give for the environment setting during a sync from version control. It concerns a restricted runner pool, which only some members may use and an organization owner chooses in claude.ai. On this refusal, resend the other settings and report the difference to an organization owner.